**Claude Code's tools and how it chooses them**

Claude Code's tools are capabilities it can call while working on a task. They include a file-reading tool, a web search tool and any number of others. Claude Code relies on semantic understanding for two decisions about them: when a tool should be called, and how the output that the tool returns should be used.